# Decision guide: where does a Claude Code problem report from VS Code end up?

Choosing **Report a problem** in the Claude Code VS Code extension can lead to three different outcomes. The entry sits in the command menu, which opens when you click `/` in the prompt box. Version, environment and connection decide the result.

**Is Claude Code at v2.1.229 or later?** That is the minimum version for reporting a problem this way.

**Is `DISABLE_FEEDBACK_COMMAND` or `CLAUDE_CODE_DISABLE_NONESSENTIAL_TRAFFIC` set?** From Claude Code v2.1.284, either environment variable turns feedback off. Opening the report then produces the notice `Feedback is turned off by your organization's policy or this environment's settings.` An organization's policy can also turn feedback off.

**How are you connected?** With feedback on, the connection determines the destination.

| Your situation | Result of submitting | Minimum version |
| - | - | - |
| Signed in to Anthropic on a first-party connection | Claude Code sends the report to Anthropic | v2.1.229 |
| Using a third-party provider | Nothing is sent; the report is saved locally | v2.1.284 for the save |
| No Anthropic credentials | Nothing is sent; the report is saved locally | v2.1.284 for the save |

In the last two cases you find out early: the report dialog states that nothing is sent before you start writing. The saved report is a local archive under `~/.claude/feedback-bundles/`, and known API key and token patterns in it are redacted.

Two version numbers therefore matter. Reporting needs v2.1.229, while the local archive and the effect of the two environment variables need v2.1.284.